An agent that the coordinator or a workflow defines during a Claude Managed Agents (beta) session looks like a variant of the session's agent when you inspect its thread. It has a `name`, `description` and `system` prompt of its own, and the rest is the session agent's config, except that `id`, `version` and `multiagent` are absent. Code that labels threads can use `name` for these agents, since no `id` is there to read. This shape of the `agent` field on a `SessionThread` is called the `inline` form.